**What Microsoft 365 audit records leave out in Claude Desktop**

Audit records for the local Microsoft 365 connector show which tool ran, but not what was passed to it or what text came back. A mail search, for instance, appears as `outlook_email_search` with neither the search arguments nor the result text. Changing `otlpContentCapture` does not add them. In Claude Desktop on 3P, the record is the `builtin_m365_call` event, and the attribute that carries the tool's name is `m365_tool`.